"Use sources you control" applies when a non-promptable Claude offering, one whose product enforces its limits, responds to end customers in sentences. It has two steps. Claude is made to answer only from the builder's own content, and the product then uses citations to check each reply against that content. The check happens before the reply is displayed. Citations can't share a request with structured outputs.